# Worked example: an internal portal page for one Claude Enterprise team

A developer is building a page that shows a team's projects, their recent sessions, and the contents of its Access bundle. The team uses the new projects experience, which gained API coverage on November 30, 2026, in beta for Claude Enterprise organizations.

**Step 1: identify the projects.** The Compliance API's project endpoints return projects from the new experience with `is_coordinated` set to `true` and IDs that begin with `chan_`. The developer stores those IDs.

**Step 2: show daily usage.** The classic project usage endpoint of the Claude Enterprise Analytics API reports classic projects only, so it can't supply this panel. The developer calls the endpoint added for the new experience:

```
GET /v1/organizations/analytics/projects
```

**Step 3: list a project's sessions.** The Compliance API's remote session list gained a filter on November 30, 2026 that returns the sessions of the projects named in it. It takes only IDs of new-experience projects, so classic project IDs stay out of it.

```
project_ids[]=chan_<rest of the ID>
```

**Step 4: refresh what changed.** A December 3, 2026 addition lets the remote session list return only sessions with activity since a given time. The query uses `order_by=updated_at` with either `updated_at.gte` or `updated_at.gt`.

```
order_by=updated_at&updated_at.gt=<time of the last refresh>
```

**Step 5: display the bundle.** On December 3, 2026, the Claude Tag API gained endpoints that read and replace the GitHub repositories and the plugins in an Access bundle. They are in beta for Claude Enterprise organizations and use the `experimental-claude-tag-2026-10-21` beta header. The portal only reads, and leaves the replace operation to administrators.